Expecting her new assistant to work through a research job step by step, a freelance developer is puzzled when it prints one reply and stops. She gave it a model and careful instructions, nothing more. This is how the Python Claude Agent SDK behaves without tools. The agentic loop, the cycle in which the model calls tools, reads the results and continues, does not exist when there is nothing to call. In Anthropic's agent-sdk-workshop guided demo, Stage 0 runs `claude-sonnet-4-6` with `mcp_servers={}` and `allowed_tools=[]` in `ClaudeAgentOptions`, and the model responds once and is done. The SDK is still working in that setup: it handles the connection lifecycle, streaming and message parsing. To get multi-step work she registers tools in `mcp_servers` and lists their names in `allowed_tools`.